`sandbox_egress_restricted` is an error code of the Claude API's Remove RBAC Group Member endpoint, which takes a User out of an RBAC Group in Claude Enterprise organizations and is not available to others. The code is returned with HTTP status 403 and is found in the response body under `error.details.error_code`. It is the only one of the endpoint's three specific codes paired with 403; the other two use status 400.